An insurance claims summarizer for a bicycle courier company is moving its Claude traffic to Amazon Bedrock. The C# developer searches the `Anthropic` package for a Bedrock client and finds herself unsure what to install or instantiate.

The Anthropic C# SDK ships Bedrock support in a separate NuGet package, `Anthropic.Bedrock`. Inside it, the choice of client follows the Bedrock endpoint that the application calls:

| Endpoint | Client | Notes |
| --- | --- | --- |
| `bedrock-mantle` | `AnthropicBedrockMantleClient` | Takes an optional `MantleAwsClientOptions` config object |
| `bedrock-runtime` | `AnthropicBedrockClient` | For the `InvokeModel` API |

Her first step is to confirm the endpoint with whoever manages the company's AWS setup. If the answer is `bedrock-mantle`, she uses `AnthropicBedrockMantleClient` and supplies `MantleAwsClientOptions` only when she has something to configure. If the answer is `bedrock-runtime` with `InvokeModel`, she uses `AnthropicBedrockClient`.